**Why a newly submitted agent proxy credential takes no traffic yet**

A credential that a teammate hands in through a Claude Code agent proxy provisioning link (a one-time link from an organization owner) is not live right away. It is created along with a rule that starts out disabled, and until an organization owner enables the submission, no traffic uses it. Expect two entries for this moment in the Compliance API feed at `GET /v1/compliance/activities`. One is `ccr_agent_proxy_credential_created`, emitted by the credential itself. The other tracks the link's lifecycle and has the type `ccr_agent_proxy_provisioning_link_submitted`.